Your response file might go unread by Anthropic if a workspace's Amazon S3 bucket is swapped or taken off too early. Under customer-owned storage for Enterprise Frontier Safeguards (EFS), which is in beta, the safe order puts the bucket change last. Before it, answer whatever the workspace still has pending as open Safety Cases, and hold off until those cases have closed.